Hamid is assembling a browser agent for a logistics broker and mapping the API's types into his own codebase. He wonders whether settings for dragging, for pressing and releasing the mouse, and for listing tabs are described by one shared type or by a separate type for each action.

The Claude beta Messages API defines a separate config override object for each of these browser toolset actions:

- `BetaBrowserLeftClickDragConfig` holds the overrides for `left_click_drag`, which presses, drags and releases.
- `BetaBrowserLeftMouseDownConfig` holds those for `left_mouse_down`, which presses and holds the left button.
- `BetaBrowserLeftMouseUpConfig` holds those for `left_mouse_up`, which releases it.
- `BetaBrowserListTabsConfig` holds those for `list_tabs`, which lists open tabs.

These config objects are distinct from the input types, such as `BetaBrowserLeftClickDragInput`, which appear as the `input` of an individual tool call.